**Finding out which roles an organization has**

To see the roles that belong to an organization through the Claude Compliance API, send a `GET` request to `/v1/compliance/organizations/{org_uuid}/roles` on `https://api.anthropic.com`, with the organization's UUID in the path. The reply holds a list of roles, such as one named "Organization Admin", together with fields for paging through longer lists. This operation is called List Compliance Roles.